One complete agenda sent at the outset, rather than questions raised piecemeal, is how a company should open its engagement with local lawyers when hiring abroad. Those lawyers are expected to advise on the local employment framework for the specific role and headcount, review or draft the local employment agreement, and point out structural issues in the proposed arrangement. The agenda is the Step 4 outside-counsel briefing request of the international-expansion skill, found in Anthropic's employment-legal plugin.